Account propensity scoring for Anthropic's whole mid-market segment is the biggest project Travis Bryant says he has run through Claude Cowork. Every fiscal year, each account in the book needs a score that helps the assigned account executive (AE) prioritize the territory. Bryant, Head of US Mid-Market GTM (go-to-market), says that in his previous companies and roles work like this ran for hundreds of hours across the RevOps, FP&A and marketing teams. He reports doing it in one night.